`stream.request_id`, spelled with no leading underscore, is how to get the request ID inside a `with client.messages.stream(...) as stream` block in the Anthropic Python SDK. The usual `_request_id` property is for the top-level object that a method returns. Reading `_request_id` on a message built from a stream raises `AttributeError`, and the same happens on a nested object.

```python
from anthropic import Anthropic

client = Anthropic()

with client.messages.stream(
    max_tokens=1024,
    messages=[{"role": "user", "content": "Say hello there!"}],
    model="claude-opus-5-6",
) as stream:
    print(stream.request_id)
```